**`auto`, `any`, `tool`, `none`: values of `tool_choice` on the Claude Messages API**

Each `tool_choice` type sets whether Claude calls a tool.

| Type | Effect |
| --- | --- |
| `auto` (default) | Claude determines whether to call a tool |
| `any` | Forces a call to one of the provided tools |
| `tool` | Forces a call to the tool you name |
| `none` | Prevents tool calls |

The forcing types return a 400 error on Claude Fable 5.2 and 5.1, Claude Mythos 5.2 and 5.1, Claude Opus 5.6 and 5.5, and Claude Sonnet 5.6 and 5.5. They also can't be used with manual extended thinking (`thinking: {"type": "enabled"}`).